**After a threshold compaction, am I free to swap my tools and system prompt, since the old history is out of the picture?**

No. On Claude models with preserved thinking, such as Claude Opus 5.6, a threshold compaction block narrows only the messages that the prefix check covers. That check compares what precedes each thinking block with what was there when Claude produced it. After the compaction block, the Claude API compares the messages from that block onward, plus `system` and `tools`, so those two must stay the same. Async tools add one reach backward: each tool call that was still running at the compaction block is compared too, along with that call's last result before the block.